The Valuecase App on the Claude marketplace has tools that deal with the activity and people in a space, which is a digital sales room or onboarding space in a Valuecase workspace. Four of them are listing tools: `list_space_action_plans`, `list_space_form_submissions`, `list_space_comments` and `list_space_owners`. A fifth tool, `create_space_comment`, is for creating a comment on a space.